No chat history was lost in the December 8, 2026 change to Claude's model selector. Users on the Free, Pro, Max, and Ultra plans can still find the conversations they had with Claude Sonnet 4.6 in their accounts, even though that model can no longer be selected on those plans. Anyone who also wants a separate copy of those conversations can export their Claude data at any time.